**Q: A/B test idea: bounce one conversation between `claude-fable-5-1` and `claude-fable-5-2`. Will the downgrade turns throw errors or bill me for wasted tokens?**

Neither happens, but those turns lose reasoning. Compatibility runs one way. Claude Fable 5.2 reads Claude Fable 5.1's thinking blocks, so moving up to `claude-fable-5-2` keeps the earlier reasoning. Claude Fable 5.1 can't read Claude Fable 5.2's blocks, so on the way back the API drops them.

The request still succeeds, and the dropped input tokens aren't billed. Claude Fable 5.1 then works without that reasoning, which can raise cost and latency on the first turn after the switch. Keep that in mind when comparing your two arms, because a downgrade turn starts without the thinking that Claude Fable 5.2 produced.